One auction house runs two assistants on the same hosted catalog service. Bidders should get only lot lookup, while staff should get everything apart from lot deletion.

The MCP connector (beta, Messages API) handles both through the `mcp_toolset` that configures a remote Model Context Protocol (MCP) server's tools. What differs is the starting point. An allowlist begins with everything off and names the tools to turn on, which suits bidders:

```json
{
  "type": "mcp_toolset",
  "mcp_server_name": "catalog",
  "default_config": {"enabled": false},
  "configs": {"find_lot": {"enabled": true}}
}
```

A denylist begins with everything on. Since `enabled` already defaults to `true`, no `default_config` is needed, and only unwanted tools are listed, which suits staff:

```json
{
  "type": "mcp_toolset",
  "mcp_server_name": "catalog",
  "configs": {"delete_lot": {"enabled": false}}
}
```

The two toolsets go in separate requests, because a server must be referenced by exactly one toolset.